`Your organization's policy isn't fully applied` is the opening of a message that a Code session in Claude Desktop on third-party (3P) may show after new Claude Code managed settings, the administrator policy for Claude Code, are deployed. An administrator looks for it by deploying the settings to a test machine first and starting a new Code session there. The absence of the message is not proof of success, since Claude Code can still leave out part of the policy.